The `thinking` field of a Claude API `fallbacks` entry does not always inherit from the request. With the `server-side-fallback-2026-07-01` beta header, the attempt uses the thinking `type` that the entry's `model` uses when a request leaves out `thinking` in three cases. The model doesn't support the request's thinking `type` (except that `between_tools` falls to `disabled` where supported), the request doesn't set `thinking`, or the entry sets `thinking` to `null`. The request's `thinking.display` still applies where the model allows it. The third case, with a placeholder model:

```json
{"model": "<substitute model>", "thinking": null}
```